# The `ui://` scheme for MCP App resources

`ui://` is the URI scheme for MCP App resources, which hold the HTML of interactive UI that an MCP server renders inside a Claude conversation. The JavaScript MCP Apps quickstart stores its URI, `ui://quickstart/dice`, in a constant named `DICE_UI`. That constant then appears in three places: the tool's `_meta.ui.resourceUri`, the URI argument of `registerAppResource`, and the `uri` field of the content entry. `DICE_HTML` in the code is the markup string.

```js
const DICE_UI = 'ui://quickstart/dice';

// in the roll_dice tool config:
//   _meta: { ui: { resourceUri: DICE_UI } },

registerAppResource(server, 'Dice view', DICE_UI, { description: 'Interactive view for roll_dice' }, async () => ({
  contents: [{
    uri: DICE_UI,
    mimeType: RESOURCE_MIME_TYPE,
    text: DICE_HTML,
    _meta: { ui: { csp: { resourceDomains: ['https://unpkg.com'] } } },
  }],
}));
```